### The request-and-reply pair, field by field

*Just show me what comes in and what I send back when Claude's code calls a tool.*

In programmatic tool calling on the Claude API (code execution tool `code_execution_20260120` or later), the response carries a `tool_use` block whose `caller.type` names the code execution version:

```json
{
  "type": "tool_use",
  "id": "toolu_abc123",
  "name": "query_database",
  "input": { "sql": "<sql>" },
  "caller": {
    "type": "code_execution_20260120",
    "tool_id": "srvtoolu_xyz789"
  }
}
```

Run the tool in `name` with the arguments in `input`, then reply in a `user` message:

```json
{
  "role": "user",
  "content": [
    {
      "type": "tool_result",
      "tool_use_id": "toolu_abc123",
      "content": "[{\"customer_id\": \"C1\", \"revenue\": 45000}]"
    }
  ]
}
```

`tool_use_id` echoes the `toolu_` value from `id`, and the running code gets your `content`. Include the paused response's `container` ID and the original `tools` array on that request.